A model-comparison playground lets users pick a Claude model and send prompts through the Messages API on the Claude API. Its maintainer wants to know which picks can return a successful reply that a safety check cut off or left empty.

These replies are classifier refusals: HTTP 200 responses with `stop_reason` set to `refusal`. On the Claude API's Messages API they are available, always on, and apply to twelve models. The Fable models are Claude Fable 5.2, Claude Fable 5.1 and Claude Fable 5. The Mythos models are Claude Mythos 5.2, Claude Mythos 5.1 and Claude Mythos 5. From the Opus line come Claude Opus 5.6, Claude Opus 5.5 and Claude Opus 5. Claude Sonnet 5.6, Claude Sonnet 5.5 and Claude Haiku 5.5 complete the list. The playground should check `stop_reason` before displaying content from any of them. Some other platforms, such as Amazon Bedrock, list fewer models.